Teams that want to move an existing codebase to AWS, modernize it, or upgrade it can do so with Claude through guided workflows that run in multiple phases. The plugin that supplies those workflows is called AWS Transform, and its entry in the Claude plugin marketplace is found at claude.com/marketplace/plugins/aws-transform.